Someone who wants to begin talking with Claude right away, whether in the web app, on a mobile device or in the desktop app, has one mode that covers all three and starts instantly. The same mode carries knowledge of the user across separate conversations, and the feature responsible for that is named Memory. This instant, cross-app, conversational mode is Claude Chat, as distinct from Claude Cowork.